**I'm new to claude-for-legal and I never remember slash commands. Am I right that policy-monitor is supposed to respond to ordinary phrases too?**

You are right. The description of the policy-monitor skill, part of the ai-governance-legal plugin in Anthropic's claude-for-legal repository, lists plain requests that it is meant to trigger on. They include "policy sweep", "does our AI policy cover this", "we want to start doing X — does the policy need updating" and "run the policy monitor". The description also says the skill is for use on a recurring schedule. These triggers match its two jobs: sweeping saved AI governance outputs for drift from the AI policy, and checking a proposed new AI practice against that policy. The explicit command, `/ai-governance-legal:policy-monitor`, is there as well.